The spawn step, by which a coordinator agent starts a subagent in a Claude Managed Agents multiagent session (beta), does not wait for the delegated work to finish. It comes back right away, without the findings. Those findings are delivered as the subagent's report in a later turn of the coordinator. A coordinator that spawns a test writer, for instance, learns the pass/fail results only when that later turn arrives.